**Leftover text after a stream breaks mid-resume**

A resumed Claude stream fails after printing a few sentences, and the app resends the request. Those sentences should be removed from the screen, because every retry that the API serves produces new output. Two other consequences matter for planning: the API charges for each retry it serves, and server tools may execute another time. This applies to retries of resuming requests under the Resumable Messages beta on Claude Platform.